**Q: How many checks should each Claude Code plugin eval case have? One on the final answer seems like enough.**

Give each `claude plugin eval` case two graders (pass/fail checks): one on the result and one on the steps Claude took. The result grader looks at something like the final message or a produced file. The steps grader is a type such as `tool_used` or `tool_order`. Together they tell you both whether the answer was right and whether your plugin produced it. This steps grader passes when Claude invoked a given skill at least once, including by its namespaced `plugin-name:skill-name` form:

```markdown
---
type: tool_used
tool: Skill
input_match: '"skill"\s*:\s*"(?:[\w-]+:)?your-skill-name"'
---
```

Replace `your-skill-name` with the skill's directory name under `skills/`.